**Q: Hi, I'm new to all this and would like to try Ample Computer. I heard you can start without handing over card details. Is that true, and how do I log in?**

Yes, that's true. According to the listing for Ample Computer, the website and app hosting plugin in the Claude marketplace, new accounts start on the free plan and you don't need a credit card. There are two ways to sign in: with Google, or with a code sent to your email. One limit to know about when starting out is that the listing reserves sending email from your app's own address for paid plans.